Sending `output-300k-2026-03-24` with a batch request has no lifting effect on the output cap of Claude Opus 5.6. This beta header provides extended batch output on models such as Claude Opus 5.5, but extended batch output isn't available on Claude Opus 5.6. With or without the header, a batch request to Claude Opus 5.6 that sets `max_tokens` above 128,000 returns an error. Ask for 128,000 tokens or fewer.